`model.differential_accessibility` is the PeakVI method that tests scATAC-seq peaks for differential accessibility between two groups of cells. It takes `groupby`, the column that defines the groups, along with `group1` and `group2`, the two values to compare. The PeakVI reference in the scvi-tools skill of Anthropic's Bio-Research plugin shows it between Leiden clusters:

```python
da_results = model.differential_accessibility(
    groupby='leiden',
    group1='0',
    group2='1'
)
```

The same method compares conditions when called with `groupby='condition'`, `group1='treated'` and `group2='control'`.